In Claude API requests, `anthropic-user-profile-id` is the header from which the API reads an end customer's user profile ID. A user profile is the record that lets Anthropic tell one end customer's traffic apart from your own usage and from other customers' traffic. The header's value must be the opaque `uprof_` ID that Anthropic issued when the profile was created, such as `uprof_011CZkZCu8hGbp5mYRQgUmz9`. Your own identifier for the customer never goes there. Include the header on every request made for that customer. Amazon Bedrock is an exception and takes the ID in the request body.